**Q: I'm reading the `k12-lesson-differentiation` skill as a developer. Am I right that the markdown outline for the math teacher plan maps heading by heading onto the document's structure?**

Yes. In the skill's math reference (anthropics/k12-teacher-skills), the outline defines both the content and the order of the teacher plan document's `sections`. Each `##` heading, such as `## Learning Objective` or `## Formative Check`, becomes one entry in `sections`, and the text under that heading becomes its blocks.

Two block types are specified for particular content. The standard, the misconceptions and the exit ticket use `from_shared` blocks, which pull content from `shared`. The bold fields in the outline use `labeled` blocks.